# The Negotiation Priority Framework

A contract review can produce many redlines (proposed edits to contract wording), and they differ in importance. The `/review-contract` skill in the Legal plugin of Anthropic's knowledge-work-plugins repository therefore has Claude organize them into three tiers of negotiation priority.

**Tier 1, Must-Haves (Deal Breakers)**, contains issues that the organization cannot proceed without resolving. Four kinds are listed: liability protections that are uncapped or materially insufficient, missing data protection requirements for regulated data, IP provisions that could jeopardize core assets, and terms that conflict with regulatory obligations.

**Tier 2, Should-Haves (Strong Preferences)**, contains issues that materially affect risk but still have room for negotiation. These are liability cap adjustments within range, the scope and mutuality of indemnification, flexibility on termination, and audit and compliance rights.

**Tier 3, Nice-to-Haves (Concession Candidates)**, contains issues that improve the organization's position but can be given up strategically. The skill names preferred governing law, provided the alternative is acceptable, along with notice period preferences, minor definitional improvements and insurance certificate requirements.

Liability appears in two tiers. Protection that is uncapped or materially insufficient is a deal breaker, whereas adjusting a cap within range is a strong preference.

The tiers determine the strategy, which the skill states in three sentences: "Lead with Tier 1 items. Trade Tier 3 concessions to secure Tier 2 wins. Never concede on Tier 1 without escalation." Under that rule a negotiator might give up a notice period preference to gain termination flexibility, but could not concede a term that conflicts with a regulatory obligation without escalating first.

The skill supports legal workflows without providing legal advice, and qualified legal professionals should review its analysis before it is relied upon.